**Q: My coworker on Windows gets an approval card when Claude wants to save a skill in Cowork's Auto mode, but on my Mac it doesn't ask. Why the difference?**

The two platforms behave differently since Claude Desktop v6.28899.2 (2026-11-19). In third-party deployments, that release changed Auto mode in Cowork on macOS and Linux: where `autoModeEnabled` was `true`, Auto mode's safety check made the decision instead of an approval card. This covered three actions: saving a skill, requesting a folder, and changing a scheduled task.

Windows kept the card, which is what your coworker sees. One limit stayed in place under the new behavior: a folder outside `allowedWorkspaceFolders` was still refused.